# Worked example: two groups, two seat tiers in Claude for Government

An organization owner wants directory groups to set seat tiers, the named access levels that determine a user's Claude models and usage limits. The names below are invented for the example: groups Analysts and Engineers, and tiers A and B.

**Adding the mappings.** On the **Group mappings** page of the organization admin portal, the owner chooses Analysts and tier A and clicks **Add**, then does the same for Engineers and tier B. Existing users in those groups are covered along with new ones. Each addition starts a full reconciliation, the pass that normally applies each identity provider push to the user list, so nobody has to wait for the provider's next sync. For a very large directory the pass can take hours.

**Dana is in both groups.** When a provisioned user belongs to several tier-mapped groups, the one highest in the tenant's group priority decides. Engineers ranks higher in this tenant, so Dana's mapped tier is B. Role mappings don't follow this rule: an order admins can't see or change decides them, and **User** can win over **Owner**.

**Tier B fills up.** Lee, an existing member in Engineers who is on tier A, keeps tier A for now. An existing **Unassigned** member would stay **Unassigned**. Sam, a new hire in Engineers, isn't added yet. Both are tried again at each full reconciliation, which a change to seat allocations or mappings starts, and when the directory updates their entry.

**Analysts should move to tier B.** A group maps to at most one tier, so the owner clicks **Remove** on the tier A mapping and adds a new mapping to tier B.